When a firewall, a proxy or Claude Code's sandbox blocks `api.anthropic.com`, requests from the single-agent-loop-kit support-desk eval never leave the machine. Anyone running Claude Code with sandboxing enabled has to allow that host, since otherwise the evals it starts hit the same wall. The runner reports this case as `APIConnectionError`. More generally, any `ERROR` line marks a call that failed to go through and needs fixing first, whereas `pass` or `FAIL` at the end of a line confirms that the model did reply.